**One AWS invoice for Claude API usage**

Paying for Claude through a single AWS invoice, with the amount counting against an existing AWS commitment, is possible when AWS does the billing. The same arrangement connects natively to AWS for auditing and for IAM, the AWS system for managing identity and access. Anthropic provides these features in Claude Platform on AWS, its Claude API option that brings the complete Claude Platform to AWS.